**Deploy a Claude model in Foundry before running the portal's commands**

Deploying a Claude model in Microsoft Foundry comes before running the commands displayed by Anthropic's Verification Portal, so a Foundry user should complete the deployment first. The portal also asks for a pair of identifiers, the directory (tenant) ID and the subscription ID. These details and this sequence make up the Azure setup for linking a cloud account to a Cyber Verification Program (CVP) application, after which the applicant selects "I've granted access" and then "Verify."